Each new franchise of a car-wash chain gets its own Claude workspace, created by a C# service that then makes a second call to link the company's Google Cloud Storage bucket. The developer would prefer a single step.

With Enterprise Frontier Safeguards (EFS, in beta), the Admin API's Create Workspace request takes the same `inference_data_privacy` settings as a bucket attach:

```json
{
  "safeguards_storage": {
    "type": "external",
    "external_storage_id": "estrg_01SDCCSbTxrXDpWc1phhtcfK"
  },
  "human_review": {"type": "disabled"}
}
```

The C# and Go SDKs name the field `InferenceDataPrivacy`, and the Java and PHP SDKs name it `inferenceDataPrivacy`.

Handle one response with care: `workspace_created_incomplete` means the workspace exists, so the service must not send the request again. Anthropic also limits the number of workspaces, so discuss a many-workspace plan with your Anthropic account team first.